`maxRetries: 10` is the first of two retry layers in the Claude Managed Agents (beta) TypeScript reference custom tool loop. The second wraps `sessions.events.send`. It retries 408, 409, 429, 5xx and errors without a status after an abortable 10-second sleep. It throws on 401, 403, aborts and anything that isn't an `Anthropic.APIError`. Remaining statuses below 500, such as the refusal from an archived session, drop the event.

```typescript
import { setTimeout as sleep } from "node:timers/promises";
const sessions = client.withOptions({ maxRetries: 10 }).beta.sessions;

await sessions.events.send(session.id, { events: [event] }, { signal });
// after a retryable failure:
await sleep(10_000, undefined, { signal });
```